An audiobook publisher's agent splits long recordings into chapters. The developer wants to restrain two different things, what its shell commands can touch and how much the agent spends, and assumes both are container settings.

Claude Managed Agents (beta) separates them. The sandbox runs `bash` and the file tools. Those are limited by environment networking, the tool set, and permission policies.

The agent loop is outside the sandbox by design and runs on Anthropic's servers. Its limits are the tool set, permission policies, and the budget that you set. A budget's amount is in cents, so "500" means $5.

To rein in shell commands, the developer adjusts environment networking. To limit spending, they set a budget. The tool set and permission policies apply to both the loop and the sandbox tools.